**Simple classification job: can Claude Opus 5.5 just answer without deliberating?**

*I'm tagging support tickets with one of five labels. Reasoning seems like overkill, so what's the off switch called?*

No such switch exists for this model. Claude Opus 5.5 uses adaptive thinking, a mode in which the model itself decides how much to think, and it is always on. What you can adjust is depth, and the control for that is the effort parameter. When a Claude API request to `claude-opus-5-5` doesn't set effort, the default of `medium` applies. For your ticket tagger, experiment with effort to steer how much Claude Opus 5.5 thinks rather than searching for a way to disable thinking.